**Which account should I test connector sign-up with?**

I'm new to this. I was going to use my work Claude account on our Enterprise plan, in my everyday browser.

**Answer:** Choose a different setup if you can. Testing sign-up from your connector, the **Continue with Claude** dialog box in the signing in with Claude beta, needs three things:

1. A Claude account that is able to add connectors.
2. No existing account in your product under that Claude account's email address, so that the test creates a new one.
3. A browser that isn't logged in to your product.

An account on a Free, Pro, Max, or Ultra plan is the better choice. With a Team or Enterprise plan, the test might be blocked, or it might add the connector for your whole organization.